**Claude Code through the Anthropic API and covered models**

Claude Code, when used through the Anthropic API, has its data handling governed by the workspace it operates in. If that workspace has retention enabled, Claude Code can use covered models, which are Mythos-class models and other models Anthropic designates for 30-day retention of prompts and outputs. For developers who sign in directly, an organization with zero data retention (ZDR) enables retention on its Claude Code workspace.